Not every member added to a Claude Design project is identified by a user ID like "user_01HX...". That form is used when the Claude Compliance API reports a `principal_type` of "account". A named access group ("compartment") is given by the group's identifier, and an authorized agent ("trusted_service") by the service's identifier. All three forms arrive in one field of the `design_project_member_added` activity from `GET /v1/compliance/activities`: `principal_id`.